**My helper builds `Request.Params` for every row of a CSV. Should it also take the beta name?** *I'm designing the method signature for a Claude Message Batch job in Java and want the beta flag in the right layer.*

Keep it out of that helper. `BatchCreateParams.Request.Params` describes a single request, with methods such as `.model()`, `.maxTokens()` and `.addUserMessage()`. In the Claude Java SDK, a beta is declared for the batch: `.addBeta(...)` belongs on the outer `BatchCreateParams` builder, not on `Request.Params`. The method that assembles the batch should therefore own the beta name:

```java
BatchCreateParams params = BatchCreateParams.builder()
    .addBeta(betaName)
    .addRequest(request)
    .build();
```

In this snippet `betaName` is the beta's string and `request` is a built `BatchCreateParams.Request`. Use the `BatchCreateParams` from `com.anthropic.models.beta.messages.batches`, and submit it through `client.beta().messages().batches()`.